**My env var is exported and I've got an org-scoped personal key. What's left to configure in TypeScript before I can call Claude?**

For the key itself, nothing, as long as the variable is named `ANTHROPIC_API_KEY`. The Anthropic TypeScript SDK reads it by default, so these two lines are equivalent:

```typescript
const client = new Anthropic();
```

```typescript
const client = new Anthropic({ apiKey: process.env["ANTHROPIC_API_KEY"] });
```

Your key type adds one more step. When an API key is a personal or service account key scoped to the organization, requests must carry the workspace ID in the `anthropic-workspace-id` request header. The TypeScript SDK offers a per-request option for selecting the workspace, so the ID can be supplied on each call.